**`Request too large` behind a gateway**

`Request too large`, or another size error seen by Claude Code developers behind an LLM gateway, is a reason for the operator to check the gateway's request size limits. Auto mode's server-side checks add a `safeguards` field to requests, and requests that carry `safeguards` can be up to about 1 MB larger than they would otherwise be.